Checking only exact and near-exact matches misses marks a competitor adopted because the direct one was taken, so user-confirmed adjacent word families are swept too, and any left unswept are passed explicitly to the full professional search. The record also shows dated sources searched and the scope (classes, jurisdictions, exact or fuzzy matching, design search or not), then tabulates each mark's source, classes and goods/services, owner, status, first use and why it matters. This is the Similar marks check in the trademark memo written by `/ip-legal:clearance`, from Anthropic's claude-for-legal GitHub repository.